To get launch copy from Claude that sticks to approved material, apply one safeguard before the writing and another after it. Up front, tell Claude to draft "using only information from these product briefs and market reports." Afterward, have it review every claim and locate a direct quote in those documents that supports it. Any claim without a quote is removed, and empty [] brackets show the spot where it stood. This pairing of a source restriction with citation verification forms a press-release prompt that reduces hallucinations, though it does not eliminate them.